Python source, sample outputs and a long method list are all pasted into one prompt at a marina that uses Claude to fill in berth rental PDFs. The developer wants a tidier layout that keeps code out of the conversation.

An Agent Skill on Claude Platform is a directory in which files have different loading behavior. A complete `pdf/` Skill might contain:

- `SKILL.md`: main instructions, loaded when the Skill is triggered
- `FORMS.md`: form-filling guide, loaded as needed
- `reference.md`: API reference, loaded as needed
- `examples.md`: usage examples, loaded as needed
- `scripts/analyze_form.py`: utility script that is run, not loaded
- `scripts/fill_form.py`: form filling script
- `scripts/validate.py`: validation script

The pasted code moves into `scripts/`, the samples into `examples.md` and the method list into `reference.md`, while `SKILL.md` points Claude to each of them.